**Can the server side influence what the Claude client in C# does after a failed request, or is the retry logic all local?**

The Claude API's response can steer it through two headers that the Anthropic C# SDK reads.

`x-should-retry` settles whether to try again. Its value is `true` or `false`, and when a response carries it, the SDK obeys the header rather than the HTTP status code.

`retry-after` settles the timing. The SDK waits between attempts for as long as this header says; otherwise it falls back on a short exponential backoff.

When `x-should-retry` is absent, the status decides: 408, 409, 429 and 5xx responses are retried, as are connection errors and timeouts. The default allowance is up to two retries, which makes three attempts in all.